**In CSS I habitually put overlays at z-index 9999. Should I do the same in Zoom immersive mode, and can old elements just stay where they are?**

No on both counts, according to the performance tips in the Zoom plugin's immersive-mode example (anthropics/knowledge-work-plugins). In the Zoom Apps SDK Layers API, `zIndex` sets stacking order, with higher values on top, and the tips recommend keeping it low, in the 0-10 range. The plugin's own samples put the background at 0, participants at 1 and a webview overlay at 2. The tips also recommend clearing unused elements to free resources, and the example shows these clearing calls:

```javascript
await zoomSdk.clearParticipant({ participantUUID: 'uuid' });
await zoomSdk.clearImage({ imageId: 'id-from-drawImage-response' });
await zoomSdk.clearWebView();  // No params per TypeDoc v0.16.36
```